**Walk me through granting write on one extra repo with Python. And is there a gotcha if other admins edit the same Claude Tag Bundle by hand?**

Send every current entry plus the new one, because an update replaces the list that you send. If the write access list holds `acme-labs/*` and `acme/api`, this Anthropic Python SDK call adds `acme/web`:

```python
client = anthropic.Anthropic()

result = client.beta.organization.claude_tag.bundles.repositories.update(
    "capp_011CZkZjLP1cWxj5EtMmdgbq",
    repositories=["acme-labs/*", "acme/api", "acme/web"],
)
```

The gotcha is real. Suppose an admin adds a repository to that list in claude.ai after you read it. Your request doesn't include it, so the update removes it. Any repository missing from a list you send is dropped, whoever added it. These calls belong to the Claude Tag API, a beta open to Claude Enterprise organizations only.